**How to wait for a Message Batch and read its results in Python**

This procedure uses the Anthropic Python SDK with the Message Batches API, which runs groups of Claude Messages requests asynchronously. It assumes you have the `id` of a batch that you already created.

*Step 1: Poll until processing ends.* Retrieve the batch in a loop, leave the loop when `processing_status` equals `"ended"`, and otherwise sleep for 60 seconds. Until all requests have finished, a normally running batch stays at its starting value, `in_progress`.

```python
import time
import anthropic

client = anthropic.Anthropic()
MESSAGE_BATCH_ID = "msgbatch_01HkcTjaV5uDC8jWR4ZsDV8d"

while True:
    message_batch = client.messages.batches.retrieve(MESSAGE_BATCH_ID)
    if message_batch.processing_status == "ended":
        break
    time.sleep(60)
```

*Step 2: Stream the results.* The batch's `results_url` property is where results are available for download, and the Console offers them too when your organization's permissions allow it. Result sets can be large, so streaming is preferable to pulling everything at once. Iterating over `client.messages.batches.results` reads memory-efficient chunks and hands you one result per pass.

```python
for result in client.messages.batches.results(MESSAGE_BATCH_ID):
    match result.result.type:
        case "succeeded":
            print(f"Success! {result.custom_id}")
        case "errored":
            print(f"Error {result.custom_id}")
        case "expired":
            print(f"Request expired {result.custom_id}")
```

*Step 3: Identify each result by `custom_id`.* This is the unique label you gave each request at creation. The API may return results in any order, so the first result you see need not belong to the first request you submitted.